Why did the host's handbook get sent back twice? An escape-room designer wanted the answer, so her developer saved every keep-alive event from the review period, hoping to piece together the reviewer's thinking. The saved events held no reasoning at all.

In Claude Managed Agents (beta), an outcome pairs a task with a rubric, and an independent grader scores each iteration. While it works, the session emits `span.outcome_evaluation_ongoing`. That heartbeat carries `outcome_id` and shows that the grader is running, but the grader's reasoning is opaque and none of it is exposed there.

The reason for a verdict is the `explanation` text on `span.outcome_evaluation_end`, which arrives with `result` when the grader finishes an iteration. A passing one reads like "All 12 criteria met: ...". Storing `explanation` for each `iteration` gives the designer a record of why each draft passed or went back.